A startup founder deploys two sites on Vercel, one built with Next.js and one without, and both embed Zoom meetings. He wants background noise suppression on each.

That feature requires SharedArrayBuffer, the JavaScript shared-memory API, which needs cross-origin isolation headers. The Zoom plugin in Anthropic's knowledge-work-plugins repository gives both Vercel setups for the Meeting SDK Web. The Next.js project returns the headers from `async headers()` in `next.config.js`:

```javascript
module.exports = {
  async headers() {
    return [
      {
        source: '/(.*)',
        headers: [
          {
            key: 'Cross-Origin-Opener-Policy',
            value: 'same-origin',
          },
          {
            key: 'Cross-Origin-Embedder-Policy',
            value: 'require-corp',
          },
        ],
      },
    ];
  },
};
```

The other project lists the same two headers in the `headers` array of `vercel.json`:

```json
{
  "headers": [
    {
      "source": "/(.*)",
      "headers": [
        { "key": "Cross-Origin-Opener-Policy", "value": "same-origin" },
        { "key": "Cross-Origin-Embedder-Policy", "value": "require-corp" }
      ]
    }
  ]
}
```

One caution applies to both: `require-corp` may break third-party iframes or content without CORS headers.